A BAMAgent, an agent on Balyasny Asset Management's internal agent platform, ran a tax-loss harvesting analysis that Chief AI Officer Charlie Flanagan described in September 2026. It explored 90,000 database tables, found the relevant mutual fund holdings data, and built its own weighting system. After a review by the firm's team, the result was more comprehensive than what a traditional approach would have produced, he said.